Disclosure, authorship and the use of AI in reviewing others' work are now governed by rules at many journals, funders and institutions. No single set applies everywhere, since each body writes its own, and the wording shifts over time. A 3-minute introduction to this subject is available in Claude Academy's beta course AI Fluency for Scientists as lesson 21, titled "Find out what you have to disclose."